**Q: If a Zoom MCP tool call comes back with no protocol error code, I can assume Zoom accepted it, can't I?**

No. The MCP error reference in the partner-built Zoom plugin for Claude (anthropics/knowledge-work-plugins) warns that some tool calls succeed at the MCP protocol layer but surface a downstream Zoom API validation error in the result payload. Its common example is `create_file_with_content`, which can return:

```
Upstream API returned error status code: 400 ... "message":"invalid param"
```

The cause is an invalid parameter value, such as a bogus `parent_id`. Check the result payload, and when this error appears, fix the argument value and retry.